**I've isolated an Office agents session by `session.id` on our Vertex AI deployment. I assume Anthropic's telemetry has a field somewhere that maps it to the employee?**

No span attribute gives you that mapping in a direct provider deployment (Google Vertex AI, Amazon Bedrock, or a gateway). The add-in has no Claude.ai user identity in this mode, so `user.email` and `user.account_uuid` are absent. You make the link yourself by correlating the session against your identity provider's logs. Three kinds of log serve this purpose:

- Entra sign-in events
- Gateway access logs
- Your bootstrap endpoint's request log

Matching the session from your custom OpenTelemetry collector to entries in these logs attributes it to a specific user.